Finding out who asked for a particular directory connector on the Claude platform means calling the `/requesters` path under that connector's request:

```
GET /v1/organizations/connector_requests/{directory_connector_id}/requesters
```

Each request a member made gets its own entry, and the entries run from newest to oldest. The beta Connector Requests API provides this as the List Connector Request Requesters endpoint.